**Q: Is Jackie Bow's team at Anthropic the group that hunts for vulnerabilities in the company's own systems, like a red team?**

No. Jackie Bow is the technical lead of Anthropic's Detection Platform Engineering team, and its focus is defensive cybersecurity. That means detecting threats and responding to potential breaches rather than probing for vulnerabilities. Day to day, the work has three parts: monitoring systems for suspicious activity, triaging security alerts (sorting out which ones signal a real threat and which are noise), and investigating anomalies before they become incidents. Bow's team also used Claude Code to build a threat detection platform, with tools that automate alert triage and speed up investigations.